Hana ships an interactive dashboard through a Model Context Protocol (MCP) server. She worries about how her code and the applications that run it will agree on supported features as releases change, and she wants to know who is responsible for that question.

Her dashboard is an MCP App, and the MCP Apps Working Group has a workstream for this. Its charter, first dated 2026-05-21, lists specification and SDK evolution as In Progress. The workstream covers protocol alignment, capability negotiation, versioning, and maintenance of the `@modelcontextprotocol/ext-apps` SDK. Its champions are Ido Salomon (@idosal), Liad Yosef (@liady), and Olivier Chafik (@ochafik), the group's three Leads. The charter gives no target date, so Hana should follow the live work in the issues and pull requests of modelcontextprotocol/ext-apps on GitHub.